**/roadmap-update**

`/roadmap-update` is a skill that ships in the Product Management plugin for Claude Cowork. It works on a product roadmap and handles three jobs: updating a roadmap, creating one, or reprioritizing it. It sits in the plugin next to `/competitive-brief`, the skill that creates competitive analysis briefs, and roadmap planning is one of the plugin's stated purposes.